**Timeline: from a settled draft to a finished document in the doc-coauthoring skill**

Anthropic's doc-coauthoring skill (`skills/doc-coauthoring/SKILL.md` in the anthropics/skills GitHub repository) is a set of instructions for Claude to guide a user through writing a document in three stages: Context Gathering, Refinement & Structure, and Reader Testing. Its later checkpoints come in this order.

1. **Three quiet iterations.** During Stage 2, Refinement & Structure, once one part of the document has gone through 3 consecutive iterations with no substantial changes, Claude is to ask whether anything can be removed without losing important information.
2. **80% or more of sections done.** Claude re-reads the entire document and gives feedback on flow and consistency across sections, redundancy or contradictions, anything that feels like "slop" or generic filler, and whether every sentence carries weight.
3. **All sections drafted and refined.** Claude reviews the complete document one more time for overall coherence, flow and completeness, offers final suggestions, and asks whether the user is ready for Reader Testing or wants to refine anything else.
4. **Reader Testing passes.** A fresh Claude instance, called Reader Claude, is questioned about the document. The document is ready when Reader Claude consistently answers correctly and surfaces no new gaps or ambiguities.
5. **Final Review.** Claude recommends that the user do a last read-through, because the user owns the document and is responsible for its quality. It also suggests double-checking facts, links and technical details, and asks the user to verify that the document achieves the impact they wanted.
6. **Completion.** Unless the user asks for one more review, Claude announces completion and gives three tips: consider linking the conversation in an appendix so readers can see how the doc was developed, use appendices for depth without bloating the main doc, and update the doc as real readers give feedback.